**If I only memorize a handful of `ant` output flags for scripting, which ones matter?**

Three global flags of `ant`, the Anthropic CLI for the Claude API, control what a successful response looks like. `--format` chooses the output format. `--transform` runs a GJSON path, a small query syntax for picking parts of JSON, against the response. `-r`, also spelled `--raw-output`, drops the quotes when the result is a string, following jq semantics.

The pairing to remember is `--transform` with `-r`, which captures a single scalar value for the shell:

```sh
AGENT_ID=$(ant beta:agents create --name "Triage Agent" --model '{id: claude-sonnet-5-6}' \
  --transform id -r)
```

Here the path `id` selects one field of the new agent, which is a beta resource, and `-r` leaves the bare string in `AGENT_ID`.